**Comparing `caller.type` with `"code_execution_20260120"`**

`caller.type` on a `tool_use` block reads `"code_execution_20260120"` whenever Claude's code made the call through programmatic tool calling on the Claude API. The tag stays the same if the request declared the `code_execution_20260521` tool version, so client code should compare against this one string to detect programmatic calls.

```json
"caller": {
  "type": "code_execution_20260120",
  "tool_id": "srvtoolu_abc123"
}
```

A check that copies the version string from the request would miss these calls when the later version is in use.